**What does the JSON look like after a tunnel certificate is archived successfully? I need field names for a parser.**

A 200 response from the Claude API's Archive Tunnel Certificate endpoint (`POST /v1/tunnels/{tunnel_id}/certificates/{certificate_id}/archive`) is a JSON object with seven fields, shown here with placeholder values:

```json
{
  "id": "id",
  "archived_at": "2019-12-27T18:11:19.117Z",
  "created_at": "2019-12-27T18:11:19.117Z",
  "expires_at": "2019-12-27T18:11:19.117Z",
  "fingerprint": "fingerprint",
  "tunnel_id": "tunnel_id",
  "type": "tunnel_certificate"
}
```

Three of them, `archived_at`, `created_at` and `expires_at`, hold timestamps, and `type` is `"tunnel_certificate"`. The others are `id`, `fingerprint` and `tunnel_id`. This endpoint is part of the Tunnels API, which requires the `anthropic-beta: mcp-tunnels-2026-06-22` header, is in research preview, and may change without a deprecation period.